**Where the `io.github.my-username/` prefix goes**

GitHub-based authentication to the MCP Registry (in preview) requires a server name beginning with `io.github.`, then the publisher's GitHub username, then a slash. A weather server from the user `my-username` is therefore listed as `io.github.my-username/weather`. For a Model Context Protocol (MCP) server distributed through npm, this Registry name is written in `package.json`, separately from the npm package name:

```json
{
  "name": "@my-username/mcp-weather-server",
  "mcpName": "io.github.my-username/weather"
}
```

The property that sets the Registry name is `mcpName`.